An event organizer has forked the Claude Buddy apps and customized them, and the fork sits in its own folder outside his clone of the onboarding repo. He wants the usual install command to push his version to each M5Stack device.

The m5-onboard skill in the cwc-makers plugin provides the `M5_BUDDY_DIR` environment variable for this. When it is set, the `--src buddy` shorthand of `install_apps.py` uses that directory ahead of every other location. On Unix:

```bash
export M5_BUDDY_DIR=/path/to/buddy/device
```

In PowerShell:

```powershell
$env:M5_BUDDY_DIR="C:\path\to\buddy\device"
```

The skill says to set the variable only for the unusual case of a bundle outside the clone, such as a fork or a customized bundle. Most installs find the `buddy/device/` directory inside the repo and need no setting.